Priya runs people operations at a logistics company. Each review cycle she emails managers a PDF of the performance framework, and each cycle the reviews come back in a dozen different shapes. She wants one process that every manager follows.

Claude Academy has a use case for this called "Performance review administrator." It is an HR walkthrough for Claude Cowork, listed at about 10 minutes. Priya would turn her company's performance framework into a skill, a reusable process that a manager runs by name, here `/manager-review`. She puts the framework, rating definitions, review template and manager cycle instructions in one folder, gives Claude access to it in the Claude desktop app, and asks Claude to build the skill. Once she shares it, every manager runs `/manager-review` against the same framework.